**Anthropic's Privacy Policy and data rights**

Anthropic's Privacy Policy explains the rights people have over their personal data, including with respect to Anthropic's training activities. They include requesting a copy of the data, objecting to its processing, and requesting its deletion. Anthropic makes every effort to respond, but it cautions that the rights are limited and that acting on requests about the training dataset is a complex process. The policy does not apply where Anthropic processes personal data as a data processor for a commercial customer.